The tax-season-organizer skill in Anthropic's small-business plugin handles the QuickBooks accounting basis in two ways during quarterly mode. If the user's QuickBooks is on cash basis, the skill uses that. If it is on accrual basis, Claude is told to note this in the output, because the accountant should confirm which basis to use for estimated taxes.